At two in the morning, Dmitri's pager goes off: the Elasticsearch cluster behind his university library's catalog has turned yellow, and some shards are unassigned. He is the only operator awake and wants one clear place to start.

The elasticsearch-cluster-health skill in the Elastic plugin for Claude diagnoses a non-green Elasticsearch cluster, meaning one whose status is yellow or red. It surfaces the single most likely cause along with remediation. The skill is meant for moments when an operator reports yellow or red status, unassigned shards or allocation failures. Dmitri has two of those symptoms, the yellow status and the unassigned shards, so his report matches its intended use. What it offers him is the most likely cause and a way to remedy it. The plugin's listing is at https://claude.com/marketplace/plugins/elastic, with an "Add to Claude" link.